On Claude Enterprise plans, Cowork's **Allow "Always allow" for connector tools** setting doesn't act alone. The setting, which decides whether members can skip per-task approval for connector tools that can make changes, works alongside custom role grants, and the most restrictive layer wins. This describes organizations where Chat and Cowork are still separate options, and the switch is found in **Organization settings > Capabilities**.